A Go programmer building the approval process for an egress proxy plans to scan uploads piece by piece as they stream in. With srt-proxy, the standalone HTTP proxy of Anthropic's Sandbox Runtime, that plan meets a known limitation. The approval process, called the decider, receives a request body in a `body` frame, and that frame is not chunked. One frame carries the whole body, up to the largest `max` of 32 MiB, which is about 43 MiB as base64. The decider has to be ready to read a frame of that size if it asks for the largest `max`. On the other side, the proxy holds both the body and its frame until the decider has read it, which is why the bodies held at once are bounded at 64 MiB.